A server's name appears twice when a Claude Managed Agents agent (beta) is set up for MCP, the Model Context Protocol. It is first the `name` in the `mcp_servers` declaration. It then reappears in `tools`, as the `mcp_server_name` of an entry whose type is `mcp_toolset`. That list may hold `agent_toolset_20260401` as well. Using one Python variable keeps the two spellings identical:

```python
server = "my-tools"
agent = client.beta.agents.create(
    name="MCP Agent",
    model="claude-opus-5-6",
    mcp_servers=[{"type": "url", "name": server, "url": "https://my-mcp-server.example.com/sse"}],
    tools=[{"type": "mcp_toolset", "mcp_server_name": server}],
)
```